**Q: I remember reading that the cybersecurity startup Outtake scanned over 20 million potential attacks in a single year. Do I have that right?**

Yes. Anthropic's July 2026 profile of Outtake, the AI cybersecurity platform founded in 2023, says the company scanned 20M+ potential cyberattacks in 2025 alone. Note the word "potential": the figure counts what was scanned as a possible attack. The same profile gives two growth figures, both measured year-over-year. Outtake grew its annual recurring revenue 6x, and it grew its customer base more than 10x. All three numbers appear in "How Outtake built a cyber investigator on Claude," published July 22, 2026.